**Q: Any real example of a hosted SSE MCP server for Claude Code plugins? And can I host my own?**

The plugin-dev mcp-integration reference gives GitHub's endpoint, `https://mcp.github.com/sse`, as an example of an official hosted service, and mentions other hosted Model Context Protocol (MCP) servers alongside it. SSE means Server-Sent Events, the server type that connects to a hosted server over HTTP and streams with server-sent events.

Hosting your own is also a listed use case: you deploy your MCP server and expose it via HTTPS plus SSE. The basic SSE configuration has this shape:

```json
{
  "hosted-service": {
    "type": "sse",
    "url": "https://mcp.example.com/sse"
  }
}
```